Writing a new text document to a path that is already taken in a Claude Managed Agents (beta) memory store fails instead of replacing what is there. The API answers `409` with `memory_path_conflict_error` and identifies the existing document in `conflicting_memory_id`. To change that document, a developer can pass the ID to UpdateMemory, which works by ID. The operation that raises this conflict is CreateMemory (SDK: `memories.create`), which uses the beta header `agent-memory-2026-07-22`:

```http
POST /v1/memory_stores/{memory_store_id}/memories
```